**Q: Half our team works in the Figma desktop app and the rest rely on Figma's cloud. My understanding is that the Figma plugin for Claude Code covers both. Can you confirm?**

Yes, you have it right. The Figma plugin's listing in the Claude plugin marketplace on claude.com states that the plugin works with both Figma's cloud server and the Figma desktop app. The plugin's job is to connect Claude Code directly to Figma design files so that it can access design context, extract component information, retrieve design tokens and translate designs into code. A team split between the desktop app and the cloud server therefore has both of its setups among the ones the listing names as supported.